A frozen conversation set is the foundation of a minimal eval for preserved-thinking fixes on the Claude API. It holds 20-30 real conversations drawn from the capture, the traffic recorded for the migration, and it stays fixed between runs. The set is needed when a fix changes model behavior on a preserved-thinking model such as Claude Fable 5.1 or Opus 5.5+ and the team has no eval yet. Fixes of that kind require one, with safety fixes as the exception.